**Q: Does MCP define its own `.well-known` suffix for finding authorization server metadata?**

It uses the standard one. The 2026-07-28 revision of the Model Context Protocol (MCP) specification, through SEP-2351, specified that MCP uses the default `oauth-authorization-server` well-known URI suffix from RFC 8414 (section 3.1) for authorization server metadata discovery, the step in which a client looks up an authorization server's metadata. When your client fetches metadata this way, the same revision adds a check: the client MUST NOT use metadata whose `issuer` differs from the issuer identifier it used for the lookup.